**What stops the Claude for commerce shopping agent from quoting a made-up price or adding a nonexistent item to the cart?**

Two rules in the open-source Claude for commerce blueprint address this.

The first governs what the shopping agent says. Products, prices, availability, and store terms are stated only when a tool result in the conversation supplies them.

The second governs what it writes. A cart write accepts a product ID only if a catalog tool or an order tool returned that ID during the same session. An invented ID fails that test. So does a real ID that the customer pastes into the chat, until one of those tools has returned it in the current session.